Marcus inherited a code-review agent written with the TypeScript Agent SDK. It sets `maxThinkingTokens` to one fixed number, and he would rather let the model judge which pull requests deserve long reasoning.

`maxThinkingTokens` is deprecated. The type that controls Claude's reasoning is `ThinkingConfig`, and it takes precedence over `maxThinkingTokens`. It has three forms. With `adaptive`, for Opus 4.6 and later, the model determines when and how much to reason, which is what Marcus wants. With `enabled`, thinking has a fixed token budget, given in the optional `budgetTokens`. With `disabled`, thinking is turned off, but only where the model and provider allow that. The first two forms also accept an optional `display` value.

```typescript
type ThinkingDisplay = "summarized" | "omitted";

type ThinkingConfig =
 | { type: "adaptive"; display?: ThinkingDisplay }
 | { type: "enabled"; budgetTokens?: number; display?: ThinkingDisplay }
 | { type: "disabled" };
```